**Code review: a retry helper that treats two CMEK errors alike**

A Python service calls the Claude Messages API from a workspace that uses a customer-managed encryption key (CMEK), a key held in the company's own key management service (KMS). The pull request adds a helper that receives the HTTP status and error code of a failed request:

```python
def next_step(status, code):
    if code in ("cmek_key_disabled", "cmek_key_unreachable"):
        return "retry"
    return "raise"
```

**Reviewer's comments**

These two codes describe different situations and need separate branches.

A 503 with `cmek_key_unreachable` means Anthropic can't reach the key, as happens during a KMS outage. Such requests can be retried. The first 503 may also lag the outage: requests that store data under the key might keep succeeding for up to 1 hour, and only then fail until the key is reachable again.

A 400 with `cmek_key_disabled` comes back for as long as the key is disabled. The remedy is in the KMS, where someone has to re-enable the key. Re-enabling restores access to the protected data, but nothing resends the requests that failed in the meantime, so our service has to remember them. Retention periods also keep running while the key is off.

Suggested version:

```python
def next_step(status, code):
    if status == 503 and code == "cmek_key_unreachable":
        return "retry"
    if status == 400 and code == "cmek_key_disabled":
        return "save_for_resubmit_and_alert"
    return "raise"
```

Our batch jobs don't need the 503 branch. The Message Batches API retries requests that fail on an unreachable key by itself, until the key is available or the batch expires.